**Q: Worst case, if our model gateway doesn't accept the web tool definitions, agents just lose browsing and carry on, right? We self-host Claude Managed Agents.**

The failure is much broader than that. Once web tools are enabled on a self-hosted Claude Managed Agents server, a model gateway that rejects the `web_search` and `web_fetch` tool definitions makes every turn fail for agents that use the default toolset. "Every turn" includes the ones that have nothing to do with the web.

Handle it before you enable anything: ask the gateway's owner to confirm that the gateway forwards both tool definitions unchanged to a provider that runs them. Also check that your inference provider supports the web tools you need. Both tools are off by default, so you can get those answers first and change the settings file afterward.